**Duplicate entries after backgrounding a named Claude Code session**

Two entries with one name, for what was really one conversation, could result from backgrounding a named session in Claude Code before v2.1.246. The extra entry was the terminal where `←` had been pressed, and it could appear in the output of `claude agents --json` beside the background session itself. A background session is a full conversation that keeps running without a terminal attached. Release v2.1.246 of agent view, a research-preview feature, fixed the duplication so that each backgrounded named session was listed once.